The `thinking` block precedes the `text` block whenever Claude thinks in Anthropic's Python streaming example, a Claude API request to Claude Opus 5.6 with `display: "summarized"`. The program prints a label at the start of each block, so the output has this order (the summary wording is illustrative):

```text
[thinking]
Compare both orders. Discount first gives $75.00, and coupon first gives $78.75. Add 8% tax to the lower one.
[text]
**Apply the 25% discount first, then the $15 coupon.** You'll pay **$81.00**. ...
```

Thinking is optional, so a stream can also start directly with text.